Marcus builds a scheduling site where appointments are dragged between calendar slots. In his automated browser test, the button has been pressed on an appointment and is still being held, and he wants to know which step drops it in the new slot.

In the browser toolset of the Claude beta Messages API, that step is `left_mouse_up`. It releases the left mouse button at a viewport coordinate, meaning a point in the browser viewport measured in pixels. Its input type is `BetaBrowserLeftMouseUpInput`, and the call arrives as a `tool_use` block with `name: "left_mouse_up"` and `toolset_name: "browser"`.

The action is the partner of `left_mouse_down`, which presses and holds the left button at a coordinate. Pairing the two performs a custom drag: the press begins it over the appointment, and `left_mouse_up` ends it at the point where the button is released.